Keys such as `inferenceBedrockProfile` and `inferenceBedrockSsoStartUrl` apply to Claude Platform on AWS in Claude Desktop on 3P even though their names say `Bedrock`; the Amazon Bedrock provider uses the same keys. A move from Amazon Bedrock still takes two changes. Replace each Bedrock model ID in the configuration with a Claude API model ID, such as `claude-sonnet-5-5`. Then give any role you reuse the Claude Platform on AWS policy, which covers `aws-external-anthropic:CreateInference`, `aws-external-anthropic:CountTokens`, `sts:TagGetWebIdentityToken` and a conditioned `sts:GetWebIdentityToken`.